**Non-HTML Claude buttons and screen readers**

A non-HTML Claude button is a sign-in or Linked billing control built for something like a mobile or desktop app, with `claude-logo.svg` as its logo. It belongs to Claude Platform OAuth, which is in beta. The logo in such a button is hidden from screen readers, because the words already name the button. This mirrors the HTML version, whose logo tag carries `aria-hidden="true"`:

```html
<svg xmlns="http://www.w3.org/2000/svg" viewBox="0 0 24 24" width="20" height="20" aria-hidden="true">
```